Marisol runs development at a small animal rescue and retypes every donor's name as "Donor A" before asking Claude to draft thank-you letters, then swaps the real names back by hand. When a letter needs the name, her organization's Claude account on the Team or Enterprise plan can spare her that step. Most donor and client information can go into that account as long as it stays within the organization's own AI use policy, the written rules that leadership signs for staff use of AI. Donor names and giving history are allowed on those terms. Marisol should read the policy, confirm that her task is covered, and work in the organization's account. Health and disability details are an exception: they stay out unless the organization has the HIPAA-ready version of Claude, available on Enterprise plans only.